**How do I get Claude Code to check my change against the design doc instead of just looking for random bugs?**

Write the review prompt yourself and name the plan you want the diff compared with. Ask for a subagent, which is a separate worker that Claude can delegate to, and spell out what counts as a finding. For a rate limiter planned in `SPEC.md`, the prompt could be:

```text
use a subagent to review the rate limiter diff against SPEC.md, check every requirement is implemented and the listed edge cases have tests, report gaps that affect correctness and skip style
```

That wording points the reviewer at missing requirements and untested edge cases from your plan. Swap in your own feature and spec file, and leave `skip style` in place.